The example text in Section 6.5 (Concomitant Therapy) of the NIH-FDA clinical trial protocol template, held in Anthropic's anthropics/healthcare repository, is offered as a guide to customize as needed. It defines a prescription medication as "a medication that can be prescribed only by a properly authorized/licensed clinician." It then names what is to be reported in the Case Report Form (CRF): concomitant prescription medications, over-the-counter medications and supplements.